Tomasz has added two plugin marketplaces to Claude Code, one from his employer and one from a community group. Both offer something called `formatter`, and he wants to be sure his commands refer to the company's copy.

Wherever a `claude plugin` subcommand takes a `<plugin>` argument, it accepts either the bare plugin `name` or the qualified form `name@marketplace`. When two marketplaces offer the same name, the qualified form is the one to use. If the company marketplace is called `my-marketplace`, he writes:

```bash
claude plugin install formatter@my-marketplace
```

Two subcommands are stricter. `configure` and `restore-set-aside` take only the qualified `name@marketplace` form, so Tomasz must include the marketplace with them even for a plugin whose name is unique.